**`tool_definition` with bash, code execution or browser tools**

A `tool_definition` object in the beta Claude Messages API defines a tool by value inside a `tool_addition` block, the mid-conversation directive that makes a tool available. Its `definition` field is a `BetaToolUnion`, whose kinds include the bash tools, the code execution tools and the browser toolset. Inline definitions come under the `inline-tools-2026-09-15` beta. Such blocks can also appear in a compaction block's `tool_changes`, which is sent back unchanged with the block.

```json
{
  "type": "tool_addition",
  "tool": {
    "type": "tool_definition",
    "definition": {"type": "bash_20250124", "name": "bash"}
  }
}
```